A twelve-person architecture practice has Claude Desktop on every laptop, and the office manager has been walking from desk to desk asking people to keep the same settings. Administrators on Team or Enterprise plans can control Claude Desktop through system policies instead. These are keys deployed to computers through configuration profiles from an MDM (mobile device management) tool on macOS, or through Group Policy or Intune policies on Windows.

The practice's plan decides whether there is a second route. On the Enterprise plan, owners can set several of these controls in Organization settings (beta) with no MDM tool, unless they need what an MDM key adds. Those settings need Claude Desktop 4.29.0 or later and follow the account, so they don't apply to a personal account. If a policy on the computer sets the matching key, the policy wins there, even if it's less strict.